`name` is the read-only string in each entry of the `except.tools` and `only.tools` lists under `web_fetch.url_sources.client_tool_results`, the block stating which custom tools' results contribute URLs that web_fetch may fetch. It belongs to the Anthropic Terraform provider's `anthropic_beta_bedrock_agent` data source for a Managed Agents agent on Amazon Bedrock. The string holds the tool's name and is compared exactly, so upper and lower case letters are different.